`errored` is how a Message Batches item resolves when two conditions meet: the item sets `prefix_mismatch_behavior` to `"error"`, and one of its thinking blocks fails the prefix check. In the Claude API, that check fails when content ahead of a block changed after Claude produced the block, or when a thinking block between others was moved or left out. The setting belongs to the beta header `anthropic-beta: thinking-binding-controls-2026-08-01`.

```json
{
  "thinking": {
    "type": "adaptive",
    "block_binding": {
      "prefix_mismatch_behavior": "error"
    }
  }
}
```